Your CA file for a Claude Enterprise MCP tunnel carries the certificate of your own certificate authority (CA), and it has a fixed form. It contains one certificate, the encoding is PEM, and the size is at most 8 kB. A separate rule covers the certificate inside the file: its signature must be SHA-256 or stronger. These rules name no certificate option, so they aren't limited to one.